Notifications at a newsroom have been quiet for months, and the developer who wired the photo archive to Claude takes the silence as proof that nothing untrusted has been added. He is about to mark monitoring as finished.

Alerts from the Compliance API are not enough for a Claude Enterprise MCP tunnel, the connection that lets Claude reach MCP servers in the newsroom's network. The tunnel's certificate authorities (CAs), which Anthropic uses to verify the proxy's server certificate, also need a direct check, once after setup and then on a schedule.

The check compares what is deployed with what is trusted. He prints the CA fingerprint of each install of the tunnel, then opens the tunnel's page in Organization settings > Tunnels and compares his fingerprints with **Certificates**. Any listed CA that nobody can account for needs follow-up with an Owner.